A release manager has a spreadsheet of who does what when CI tests start failing, and wants a reviewable file that governs a Claude agent instead. She also has a production error rate to watch later.

The monitoring loop in Claude Academy's AI-native SDLC playbook keeps this in version-controlled bands.yaml. The example for CI test failure rate is:

```yaml
metric: ci_test_failure_rate
baseline: rolling_30d
rules: western_electric
tiers:
  1sigma: { action: log }
  2sigma: { action: diagnose,
            tools: "Read,Grep,Bash(gh run view *)" }
  3sigma: { action: propose,
            routes: [pull_request, runbook:rollback-deploy] }
```

Each tier is a number of standard deviations above the 30-day mean. The first logs, the second has Claude diagnose read-only, and the third allows a pull request or the pre-approved rollback runbook. The playbook applies the same file to a production metric, an endpoint's 5xx rate, by changing only the first line to `metric: status_5xx_rate`.